A user profile ID tells Claude which end customer a request belongs to, where an end customer is one of the customers your company serves. On Amazon Bedrock, the ID goes in the request body. When you offer zero data retention (ZDR) there, every request that you move into the ZDR-enabled AWS account for an eligible end customer includes that customer's own ID. Start moving this traffic only after your Anthropic account team confirms that ZDR is on.